The endpoint `/v1/messages` defines the scope of the data handling eligibility for citations on Claude Platform. Citations make Claude return the document passages that support its claims, and the feature is eligible for HIPAA readiness and for zero data retention, the latter with restrictions on Covered Models. The list of applicable endpoints for those statuses has a single entry, `/v1/messages`, and names no other path.